**Q: First production launch on the Claude API. I've tuned prompts and caching. Is there anything in the SDK client itself that affects my worst-case response time?**

Yes, the client's timeout and retry settings. Levers such as caching and a trimmed prompt shorten the typical task and its p90, but they don't bound the slowest tasks (p99). Timeouts and retries belong to the group of levers that do. Compare the values that your client uses with your application's latency target, and look up which API errors are retried. Keep headroom under your rate limits as well, so that retries after 429 errors don't become the tail. Find out first why your slow tasks are slow, because that decides which limit fits.